Did anyone on the board read the annual report, and did they get as far as the part about funding? The director of a small animal shelter asks herself this every year after sending it out. If she shares the report through Docfarm, a plugin in the Claude marketplace that turns content into trackable links, she gets data on the question. Docfarm tracks engagement on shared links and shows three things: who opens the link, the total page views, and the time spent per section. The first tells her which board members opened the report, and the second shows how much it was viewed overall. Time spent per section lets her compare the funding part against the rest of the document.